**Where does `betas:` go when creating a batch in Ruby?**

*I tried putting `betas` inside each request's `params` on `client.messages.batches.create`. Is that the right spot for turning on a beta feature in the Claude Ruby SDK?*

Two things need to change. First, beta features in a Message Batch go through the beta namespace, `client.beta.messages.batches`. Second, `betas:` sits beside `requests:` as an argument of the call, outside the individual requests:

```ruby
batch = client.beta.messages.batches.create(
  betas: beta_names, # the beta features you are enabling
  requests: [{
    custom_id: "request-1",
    params: {
      model: :"claude-opus-5-6",
      max_tokens: 16000,
      messages: [{ role: "user", content: "Draft a release summary" }]
    }
  }]
)
```

A Claude API batch that uses no beta features is created with the regular `client.messages.batches`.